An insurance-quote chatbot on Claude has an older test script whose output uses its own field names, and the team also wants a dashboard of scores. The developer wonders whether to write a converter plug-in and swap the standard report for the dashboard.

The claude-api skill keeps a schema reference in `shared/evals/report/` that defines the fields its eval reports expect, and that is the place to check when results land in a different shape. Writing a custom adapter is a feature of the full viewer (`build-report.mjs`) only, which is usually absent; the lite builder has no such option. The same reference has a part titled "Pages beyond `report.html`" covering extras such as a chart, an on-page diff or a dashboard. An extra page is built when the user asks for it and sits beside the main deliverable, never in its place.